No shared password should live on the server that writes an independent bookstore's staff-pick blurbs with Claude, its developer has decided. She chose **Public key / Private key** (`private_key_jwt`) for her Okta service app. Now she is unsure what the token request carries in place of a secret.

It carries a signed assertion. When a workload fetches its Okta token for Workload Identity Federation (WIF) with the Claude API, the `client_assertion` field holds an RFC 7523 JWT that the workload builds and signs with the Okta app's private key. The companion field `client_assertion_type` is set to the JWT bearer URN. In Python, the data posted to Okta's `/v1/token` endpoint is:

```python
data={
    "grant_type": "client_credentials",
    "scope": "anthropic.access",
    "client_assertion_type": "urn:ietf:params:oauth:client-assertion-type:jwt-bearer",
    "client_assertion": build_signed_client_assertion(),
}
```

Here `build_signed_client_assertion()` stands for her own signing code. The `access_token` that Okta returns is the JWT she hands to the Anthropic SDK.